**Templates in skills for Claude for Excel and Claude for PowerPoint**

Claude for Excel and Claude for PowerPoint, two of the Microsoft 365 add-ins, can load a template that comes with a skill. Skills supply Claude with specialized knowledge and workflows, and the ones enabled in your Claude settings are available in the add-ins. If you build a skill with a specific Excel or PowerPoint template, these add-ins can load that template exactly into the file you currently have open.